With CMEK (customer-managed encryption keys) set up on Claude Enterprise, the organization's key covers eight types of artifact content, both in conversations and in the **Artifacts** tab:

* Claude Design
* Claude Slides
* Claude Docs
* Claude Data
* Claude Motion
* Claude Sheets
* Claude Whiteboards
* Design systems, which are in beta

The retired standalone Claude Design app at claude.ai/design is treated separately, and its data might not be encrypted under the organization's key.